**Does a school district have to pay for Claude for Teachers?**

Qualifying organizations do not pay for it through July 30, 2028. Anthropic offers Claude for Teachers to U.S. K-12 schools and districts as a free Enterprise offering. Two conditions come with that price. The first is eligibility: the free access goes to organizations that qualify, within the K-12 sector in the United States. The second is time: the free period has a stated end date of July 30, 2028. A district planning around Claude for Teachers can treat it as a no-cost Enterprise product up to that date, provided the district qualifies.